Marisol volunteers at a neighborhood history society and has a box of photographed flyers, letters and meeting notices. She has been retyping them one evening at a time so that members can search them.

Claude's vision capability fits this job. Claude reads unstructured text and information inside images and PDFs and turns it into structured text. The Claude Cookbook recipe "How to transcribe documents with Claude" (published March 3, 2024) demonstrates this with the Anthropic Python SDK and the model `claude-opus-5-5`.

Its worked examples use PNG and JPEG images: typed text from a screenshot, handwritten notes, a form mixing print and handwriting, a question about a page, and an org chart converted to JSON. Each one sends a user message containing the image and a text instruction through `client.messages.create`. Marisol can do the same for each photograph, writing an instruction that says what to transcribe.